**Q: Some of our Claude API federation setups pass a workspace and others don't. When do I actually have to specify one?**

It depends on how many workspaces the federation rule covers. In Workload Identity Federation (WIF), the token exchange evaluates a federation rule and mints a token scoped to a workspace. If the rule is enabled for all workspaces, or for more than one, you must name the workspace you want. Send its tagged `wrkspc_...` ID in the `workspace_id` field of `POST /v1/oauth/token`, or set `ANTHROPIC_WORKSPACE_ID` when the Anthropic SDK performs the exchange.

For a rule bound to a single workspace, the value is optional. Leave it out and the server selects the one workspace the rule is enabled for.